A spreadsheet of prompt sizes recorded on Claude Opus 4.6, or on any other model before Claude Opus 4.7, is the wrong basis for budgeting on Claude Fable or Claude Mythos 5, 5.1, or 5.2. Those six models report usage and bill by the Claude Opus 4.7 tokenizer's counts, so old figures shouldn't be used for cost estimates or for judging whether a prompt fits the context window. Replace them with fresh results from `messages/count_tokens`, passing the `model` ID you intend to use, for example `"claude-fable-5-2"`.